**Which values can `verdict` take in `RULE_REVIEWS.json`?**

There are three. The code-modernization plugin for Claude Code records business rule reviews in `analysis/$system/RULE_REVIEWS.json`, and its `modernize-review` command maps each option in the pop-up to one value:

| Option chosen | `verdict` |
|---|---|
| Right | `confirmed` |
| Wrong, or not wanted | `wrong` |
| Not sure | `discuss` |

So `confirmed` marks a rule that is correct and wanted. A `wrong` rule either misdescribes the code or describes something the code does today but should not. A `discuss` rule needs a discussion before it is settled.